Sometimes an agent in Claude Managed Agents needs only a model ID, and sometimes it also needs a speed, an effort level or an inference geography. One field on the agent object covers both cases. Passing a plain string such as `"claude-opus-5-6"` selects the model alone, while passing an object with `id` plus any of the optional `speed`, `effort` and `inference_geo` keys adds those settings. That field is `model`.

```json
{"name": "Quick helper", "model": {"id": "claude-opus-5-5", "speed": "fast"}}
```

Fast mode through `speed` applies only on a model that has it.